After tightening his booking assistant so that it asks before acting, a product manager at a travel company sees every test pass. Customers now complain that it asks for confirmation on trivial requests, and he wonders why no test caught it.

His tests checked one direction only. Anthropic's guide to the anatomy of effective commerce agents (September 2026) says effective evaluation requires testing both desired and undesired behaviors. For every positive case, a team should write its negative counterpart: a "should serve" for every "should refuse," and a "should just do it" for every "should ask." Authors Ali Shazal and Matthew Koen call missing negatives "the most common gap we find in a suite."

In practice he goes through each case where the assistant should ask a question and adds a paired case where it should complete the request without asking.